`client.beta().sessions()` handles Managed Agents sessions in the beta part of the Anthropic Rust SDK. Awaiting `create`, `retrieve`, `update` or `archive` returns a `BetaManagedAgentsSession`. Awaiting `list` returns `Page<BetaManagedAgentsSession>`, a page of sessions, and awaiting `delete` returns `BetaManagedAgentsDeletedSession`. The six methods map to these endpoints:

```text
create(SessionCreateParams)      POST   /v1/sessions
retrieve(SessionRetrieveParams)  GET    /v1/sessions/{session_id}
update(SessionUpdateParams)      POST   /v1/sessions/{session_id}
archive(SessionArchiveParams)    POST   /v1/sessions/{session_id}/archive
list(SessionListParams)          GET    /v1/sessions
delete(SessionDeleteParams)      DELETE /v1/sessions/{session_id}
```